An LLM judge is the model that checks answers in an eval and decides whether they're right, and it's generally best to choose one that didn't write those answers. If Claude Haiku 4.5 produced the output being graded, for example, a different model would do the grading. Claude Academy pairs this with a second practice for testing a judge's reliability on free text: grading a handful of saved answers by hand and comparing your grades with the judge's decisions.